Looking for the place to state which tool calls may run across an entire toolset in Claude Managed Agents (beta)? The setting is nested inside the toolset's own entry, supplied when the agent is created. Start from the agent's `tools` array, which C# and Go spell `Tools`, find the toolset entry, and set `default_config.permission_policy`. The path is `DefaultConfig.PermissionPolicy` in C# and Go and `defaultConfig.permissionPolicy` in Java and PHP. In Python, on an MCP toolset, it looks like this:

```python
{
    "type": "mcp_toolset",
    "mcp_server_name": "github",
    "default_config": {
        "permission_policy": {"type": "always_ask"},
    },
}
```